**Glossary of typing- and stream-related signals in an `anthropic` Python SDK 1.x upgrade**

A *signal* is a string whose presence suggests that Python code needs attention when `anthropic` moves from 0.x to 1.x. The entries below concern imports, response objects, streams and request bodies.

**`LegacyAPIResponse`, `_legacy_response`.** These appear in annotations and imports of a class that 1.x removed.

**`with_raw_response`.** This marks call sites that ask for the raw response; each one joins the list of hits.

**`ProxiesTypes`, `Transport`.** They are renamed or removed exports when imported from `anthropic`.

**`AsyncTransport`, `ProxiesDict`.** They are affected when imported from `anthropic._types`.

**`BetaBase64PDFBlockParam`, `READ_MAX_BYTES`.** Both belong to the same set of renamed or removed exports.

```python
from anthropic import ProxiesTypes        # signal
from anthropic._types import ProxiesDict  # signal
```

**`.parse(` with `stream=`.** The pattern of interest is `messages.parse(stream=...)`. Parse methods from other libraries, pydantic's `.parse_obj` among them, are a different thing and need no edit.

**`isinstance(` against `Stream` or `AsyncStream`.** Such a type check is reviewed when it is aimed at message streams.

**`body=` holding `bytes`.** On the low-level methods `client.get`, `client.post`, `client.put`, `client.patch` and `client.delete`, the type of the value determines whether the line is a signal. Raw bytes arrive in three typical shapes: a `b"..."` literal, the result of `.encode()`, or a variable that already holds bytes. A search finds the `body=` text, but the variable case requires tracing where the value came from.